**`addTools()` with a raw tool definition (Anthropic TypeScript SDK)**

`BetaToolRunner.addTools()` (beta `inline-tools-2026-09-15`) sends a raw tool definition exactly as given, and the tool runner never runs it. The runner also stops running any tool of the same name. That fits server tools, which the API runs, such as web search. A raw client tool has nothing to execute it: a call to one gets the same "not found" error result as when the definition is passed in `tools`.

```ts
runner.addTools({ type: 'web_search_20250305', name: 'web_search' });
```